The MCP Inspector, the browser-based tester in the Python MCP (Model Context Protocol) SDK, tests a single tool in four steps. Taking an example tool named `read_doc_contents`:

1. Select the tool from the list.
2. Fill in its input, such as `deposition.md` for `doc_id`.
3. Click "Execute Tool" in version 2, or "Run Tool" in version 1.
4. Check that the result reports success and contains the expected output.